On her first day at an agency, Amara copies a command from a colleague's notes to switch a Claude Code plugin on:

```bash
claude plugin enable formatter --scope user
```

It fails with `Plugin "formatter" is installed at project scope, not user. Use --scope project or omit --scope to auto-detect.`

The `--scope` flag names the settings file that `claude plugin enable` writes to. When the plugin isn't declared at the scope you pass, Claude Code writes an override only if that scope takes precedence over the declaring one. Any other scope produces this failure. Here the plugin is declared at project scope, and user scope doesn't outrank it. Either of the two fixes in the message works:

```bash
claude plugin enable formatter --scope project
claude plugin enable formatter
```

The second form checks local, project, then user settings and uses the first that mentions the plugin.